`thread={"type": "create"}` starts a message thread, the beta Messages API feature that keeps a conversation on the server briefly. In hand-written Python code, the same request serves the first turn and a replay, which rebuilds a thread that can't be continued. It carries `system` and the full conversation: `history`, your saved copy, plus `new_messages` for this turn. `SYSTEM` holds the system prompt.

```python
reply = client.beta.messages.create(
    model="claude-opus-5-6", max_tokens=16000, cache_control={"type": "ephemeral"},
    system=SYSTEM,
    messages=history + new_messages,
    thread={"type": "create"},
    betas=["message-threads-2026-08-12"],
)
```